**`anthropic.claude-opus-5-5`: the model ID on Amazon Bedrock**

`anthropic.claude-opus-5-5` is the value of `model` in the example Claude Messages API request for Amazon Bedrock. It is the ID `claude-opus-5-5` with an `anthropic.` prefix added in front:

```json
"model": "anthropic.claude-opus-5-5"
```

The examples for two other platforms, Claude Platform on AWS and Google Cloud (Anthropic managed), leave the prefix off:

```json
"model": "claude-opus-5-5"
```

Both Amazon Bedrock and Claude Platform on AWS are AWS routes, yet only the Bedrock example has the prefixed form.